**Q: If the Claude CLI validator isn't available inside Cowork, does a new plugin still get checked before it's packaged? I believe it does.**

You are right. In Phase 5 (Review & Package) of Anthropic's create-cowork-plugin skill, Claude summarizes each component it created and its purpose, asks whether you want adjustments, and then checks the plugin structure by running:

```bash
claude plugin validate <path-to-plugin-json>
```

If that command is unavailable, for example when running inside Cowork, the skill tells Claude to verify the structure manually and report what passed and what didn't, the same way the CLI validator would. Claude must fix any errors before proceeding to packaging.